The MCP Progressive Disclosure Working Group supports reference extensions for varied strategies of organizing Model Context Protocol (MCP) primitives, for example grouping, tool-search and code-mode. It gives two reasons. Many possible organization mechanisms are emerging, so it may be too early to select one canonical pattern. In addition, different servers are implementing similar features, and the lack of standardization limits clients' ability to leverage them effectively.